**Inserting a reminder now and stripping it out next turn**

An agent harness might attach "run the tests first" to the newest message and delete that text before the following request. With Claude Fable 5.1, the deletion is an edit to history and has two effects. Thinking blocks after the edit fail the Claude API's prefix check, since content before them changed, and the prompt cache is invalid from that point on. The safe route is a message that the API clears by itself: a turn-scoped system message (`role: "system"`, `clear_at: "next_user_message"`), a beta feature requiring the `mid-conversation-system-clear-at-2026-08-21` header.